Capturing real request bodies, setting up a test slice and replaying conversations live against the Claude API are steps that a coding assistant should not take alone. The owner of the request-building code has to take part or give approval, including for each live replay. These steps supply the evidence about which edits break earlier `thinking` blocks on a model like Claude Fable 5.1, which is why the preserved-thinking migration workflow runs as an interactive process.